# Briefing: who changed a federation rule, and when

**Subject.** This briefing covers the audit fields returned by the `anthropic_federation_rules` data source in the Anthropic Terraform provider, which is in public beta.

**What is recorded.** Every item in the data source's `items` list describes one federation rule, with three pairs of fields for its history:

- Creation is recorded in `created_at` and `created_by_actor_id`.
- The most recent update is recorded in `updated_at` and `updated_by_actor_id`.
- Archiving is recorded in `archived_at` and `archived_by_actor_id`.

Each `_actor_id` field holds the tagged ID of the actor that performed the action, with a `user_` or `svac_` prefix. All six fields are strings.

**What archiving means.** A value in `archived_at` marks the rule as archived, and an archived rule rejects token exchange.

**Getting a complete picture.** The `include_archived` argument defaults to false, so a default query leaves archived rules out. A review that needs to see who archived a rule has to turn it on:

```hcl
data "anthropic_federation_rules" "audit" {
  include_archived = true
}
```

**Controlling the scope.** Two more optional arguments change what comes back. The `issuer_id` string restricts the result to rules that reference a given federation issuer, which suits a review of one issuer at a time. The `max_items` number sets the most items to fetch. In the block above it is unset, which, like a value of 0, causes all items to be fetched. Any other limit can leave rules out of the review.